Treating every failed Slack channel setup as "nothing happened" is a mistake with the Claude Tag API, which is in beta for Claude Enterprise organizations only. The request has two steps, and the channel can be set up while the second step, applying settings, fails. The caller then finds the new channel's ID in `error.details.slack_channel_id`, although that value can't be trusted when the status is `409` and the code is `slack_channel_set_up_settings_conflict`. Failures of this kind are called channel setup errors.